# Decision Guide: Should This Claude Workload Go Through the Batch API?

The Batch API on Claude Platform discounts all tokens in a request by 50%, cached ones included. The price of the discount is timing, because results may arrive any time within 24 hours. Three questions settle whether a workload should use it.

**1. Is anyone waiting on the response?** If a person needs the answer now, keep the request on the interactive path. If no one is waiting, the request is a candidate, and the default is to batch it.

**2. Does the workload rely on a feature that batching excludes?** Batching combines with most other cost levers, with three exceptions: fast mode, message threads, and Claude Managed Agents sessions. A job that depends on one of these cannot be batched in that form.

**3. Is it unattended agent work?** In that category batching ranks second among free cost levers, behind prompt caching.

| Workload | Path | Reason |
| --- | --- | --- |
| Evaluation run | Batch API | No one is waiting |
| Backfill | Batch API | Results can wait up to 24 hours |
| Recurring scheduled run of an issue-triage agent | Batch API | Scheduled and unattended |
| Live chat with a customer | Interactive | A person is waiting |
| Request using fast mode | Not batched | Does not combine with batching |
| Job using message threads | Not batched | Does not combine with batching |
| Claude Managed Agents session | Not batched | Does not combine with batching |

A workload that already uses prompt caching can still move to the Batch API, since the discount reaches the cached tokens too.